An energy-tariff comparison service lets Claude search for suppliers, open their pages and run calculations on the prices. Its developer is refreshing the tool list and wonders whether the newer versions require adding beta headers to the client.

They did not. On June 11, 2026, three tool versions became available on Claude Platform, each with no beta header required:

| Tool | Version |
|---|---|
| Code execution tool | `code_execution_20260521` |
| Web search tool | `web_search_20260318` |
| Web fetch tool | `web_fetch_20260318` |

The code execution version disclosed the 90-second per-cell time limit in its tool description, so Claude could budget long calculations. The search and fetch versions added the `response_inclusion` parameter, which dropped consumed result blocks from the API response in agentic workflows. The developer adopts a version by putting its string in the tool's `type`.